**Three eval runs on disk, only two in the report, nothing in the logs. I'm using the claude-api skill's report builder for my Claude app. Corrupt data?**

Look at the directory name before you suspect the data. The report builder reads a variant (one version of your app under evaluation) only when its directory is named exactly `baseline` or `v<N>`, meaning `v1`, `v2` and so on. Anything else is ignored silently, which explains the clean logs. `v1-better-prompt` fails because of the suffix, and `variant_a` fails because it doesn't match the pattern at all.

Rename the missing run's directory to an unused `v<N>` and rebuild the report. If the old name told you what the run was about, move that wording into the first line of the variant's `change.md`.